**Tunnel client is connected, yet nothing arrives from Claude**

*I've confirmed the client for our Claude Enterprise MCP tunnel is connected. We have more than one claude.ai organization, if that matters. What can I check in claude.ai itself?*

It matters. The tunnel has to be in the same organization as the connector, so confirm that the connector's organization lists it under **Tunnels**. An Owner or Primary Owner can see this at **Organization settings > Tunnels**.

Next, look at the tunnel's page for **Needs certificate**. As long as that status shows, Claude doesn't send the tunnel any requests, and the tunnel needs a certificate before the connector can work.

When both checks pass, turn to the connector URL: its subdomain must match a route, and it must include your MCP server's path.